A municipal library runs its inventory on an old desktop program with no way to connect other software to it. Tomás, the library's only developer, is tired of watching staff retype records by hand and asks whether anything can work the program the way a clerk does.

Computer use on the Claude Platform is built for that kind of job. It lets developers build agents that operate software they can see. The agent is given a screenshot, and then it clicks, types, and scrolls the way someone at the keyboard would. Because it works from what is on the screen, it can operate applications that were never built for automation. Anthropic made computer use generally available on the Claude Platform along with the Skills API and the Files API, so Tomás can build his agent against the inventory program's ordinary windows.